# Design note: building a roadmap case from Claude's feedback workbook

**Goal.** Decide whether a recurring customer complaint deserves a place on the roadmap, using the workbook that the Claude app produced from support conversations, survey responses and interviews.

**Evidence of momentum.** A raw count alone can mislead. The workbook's trend analysis records both the absolute number of mentions and the rate of change, so it reveals velocity and direction. An issue raised 5 times three months ago and 40 times last month is accelerating, which is a different situation from an issue that has stayed level.

**Evidence of scope.** The feature request tracker helps group related asks and estimate their impact. It supports either conclusion: a case that the item should be prioritized, or a case that it should not.

**Evidence in the users' own words.** A pitch to leadership or a PRD (product requirements document) needs user voice rather than summary statistics. The quote repository supplies it, holding the most representative and compelling quotes for each theme.

**Known risk: an unrepresentative sample.** Claude describes what is in the data, but the person making the case must decide whether that data reflects the actual user base. Several distortions are plausible. Power users may comment more often than typical ones, enterprise accounts route complaints through dedicated account managers, and on NPS (Net Promoter Score) surveys promoters tend to write comments while detractors only choose a number.

**Mitigation.** Ask Claude for the breakdown of feedback by user segment and whether any one group is over-indexed. The answer helps show whether a rising trend comes from an echo chamber, where a few vocal groups dominate, or from the broader user base.